**Q: My "all finished" alert from a Claude Code Stop hook goes off while background jobs are still running. Can the hook tell the difference?**

It can. The `Stop` event means that the main agent finished responding, which may only be a pause. Two arrays in the hook's input separate "session is done" from "session is paused waiting for background work to wake it back up": `background_tasks` lists in-flight tasks, and `session_crons` lists the session's scheduled wakeups. When nothing is in flight or scheduled, they are empty, so send your alert only in that case. One condition applies: the arrays are present when the task registry is reachable. A missing array therefore isn't the same signal as an empty one, and your script should handle that case too.